After a product demo, a sales engineer has the picture in one file and the sound in another, both captured raw by a bot built on the Zoom Meeting SDK for Windows. He needs a single clip to share with his team.

The zoom-meeting-sdk-windows skill in the partner-built Zoom plugin for Claude handles this with one ffmpeg call that takes two inputs. Since raw YUV video and raw PCM audio have no headers, each input is preceded by flags that describe its format:

```cmd
ffmpeg -video_size 1280x720 -pixel_format yuv420p -f rawvideo -i output.yuv ^
       -f s16le -ar 32000 -ac 1 -i audio.pcm ^
       -c:v libx264 -c:a aac -shortest output.mp4
```

The first line describes and loads the video, and the second does the same for the audio. The third, `-c:v libx264 -c:a aac -shortest output.mp4`, produces the combined MP4.